**I assumed the Zoom plugin's webhook handler checks the signature on every request before it does anything else. Is that the order?**

No. In the Zoom plugin's basic webhook server example, the `/webhook` handler first looks for Zoom's CRC (Challenge-Response Check) validation request, identified by `event === 'endpoint.url_validation'`, and answers it before any signature check. Every other event has its signature verified, and an invalid one gets a 401 "Unauthorized" response. A valid event is passed to `handleEvent(event, payload)`, and the server then responds with status 200.

```javascript
if (event === 'endpoint.url_validation') {
  return handleCRC(req, res);
}

if (!verifySignature(req)) {
  console.error('Invalid signature');
  return res.status(401).send('Unauthorized');
}

handleEvent(event, payload);
res.status(200).send();
```